**Q: In my permission callback I want to trust tools from certain MCP servers and prompt for the rest. How do I find out where a tool's server came from? TypeScript Claude Agent SDK.**

Read the server's `source`. Version 0.3.274 of the TypeScript Claude Agent SDK exposed that information in three places:

- The options passed to `canUseTool`, the permission callback, gained `mcpServer: {name, source}`.
- Tool hook inputs gained `mcp_server`.
- MCP server status rows gained `source`.

These fields were added so that a host application can key trust on `source === "sdk"`. Mind the spelling difference when you write the check: the field is camelCase `mcpServer` in `canUseTool` options and snake_case `mcp_server` in hook inputs.